The shared CI template at a recipe-video captioning company injects `ANTHROPIC_API_KEY` into every job. One new Python job should instead prove who it is with its own identity token and administer the Claude organization.

Workload Identity Federation (WIF) on Claude Platform does this once an admin has created the `org:admin` federation rule in the Claude Console. The job constructs the Python SDK client with no arguments, `anthropic.Anthropic()`, and points it at the rule through the environment:

```bash
export ANTHROPIC_FEDERATION_RULE_ID=fdrl_...
export ANTHROPIC_ORGANIZATION_ID=00000000-0000-0000-0000-000000000000
export ANTHROPIC_SERVICE_ACCOUNT_ID=svac_...
export ANTHROPIC_IDENTITY_TOKEN_FILE=/path/to/jwt  # or ANTHROPIC_IDENTITY_TOKEN
unset ANTHROPIC_API_KEY ANTHROPIC_AUTH_TOKEN
```

The service account ID names the rule's target. The last line matters here, since both variables take precedence over federation and the injected key would otherwise win. The SDK also accepts these settings as explicit constructor arguments. `ANTHROPIC_WORKSPACE_ID` is required only if the rule is enabled for all workspaces or more than one.